Consider two Python services that stream from the Claude API. The first just forwards each event onward and wants to keep memory use down, so a bare iterable of events with no final message object suits it; in the Anthropic Python SDK that is `client.messages.create(..., stream=True)`. The second wants the response accumulated, SDK-specific events and the final message at the end, which points to `client.messages.stream(...)`.